`get_embedding(text: str) -> list[float]` is the Python helper that produces VoyageAI embeddings in the March 2024 Claude Cookbook RAG tutorial for Claude and MongoDB. Before it calls VoyageAI through the client `vo`, it checks for blank input with `not text.strip()`. When that check is true, the function prints "Attempted to get embedding for empty text." and returns an empty list, so no VoyageAI request is made.

```python
def get_embedding(text: str) -> list[float]:
    if not text.strip():
        print("Attempted to get embedding for empty text.")
        return []
    embedding = vo.embed(text, model="voyage-large-2", input_type="document")
    return embedding.embeddings[0]
```